An IT administrator at a software firm has already set rules for which Claude Code plugins engineers may use. Hearing that people can now add their own code to change the tool's behavior, he worries that he will need a separate system to manage it.

His current plugin controls already reach this code. The feature is called mods: small TypeScript functions that run before, after, or instead of what Claude Code does, such as calling a tool or asking for permission. Anthropic states that mods ship inside plugins, so existing plugin controls apply to them. Whatever he has configured to govern plugins therefore covers the mods those plugins carry. On Team and Enterprise plans, and on any machine with managed settings, a built-in mod called sec-default also loads first. Mods are still not sandboxed, so he should tell engineers to install them only from trusted sources.